The studio servers of a community radio station have permanent public addresses, and its playlist agent is normally started from there. A board member suggests refusing Claude traffic from anywhere else. The developer then remembers the backup site and two producers who launch runs from home.

What the board member describes is the organization's IP allowlist, an optional measure for securing Claude Managed Agents (beta). An organization admin sets it up. It is worth considering when two conditions hold: you use the first-party Claude API, and your organization's requests come from fixed public IP addresses that you control.

The risk is lockout, because addresses left off the list can be locked out. The backup site has to be included, and the home connections may fail the second condition altogether. Before asking the admin, the station should account for every place its requests come from.